**My PreToolUse hook returns `"allow"` and Claude Code prompts me anyway. I thought a hook's answer was final?**

It isn't. A PreToolUse hook, a shell command that Claude Code runs before the permission prompt, can't bypass permission rules. Claude Code evaluates deny and ask rules whatever the hook returns. If a deny rule matches, the call is blocked, and that includes deny rules set in managed settings. If an ask rule matches, you're prompted, whether the hook said `"allow"` or `"ask"`. A matching ask rule is therefore one thing to check in your case.

This deny-first precedence applies to hooks defined in settings files and to hooks in a plugin's `hooks/hooks.json`. An installed mod that handles the `tool.check` event is a separate case with its own conditions.